**Attaching a query value or header to a call that takes none**

An essay-feedback platform checks on its grading batches with the Anthropic TypeScript SDK. A developer has to send an undocumented query value on that lookup, and an additional header on another call. She has started building URLs by hand, since `client.messages.batches.retrieve()` silently drops extra parameters.

Request options handle both needs. They form an object passed as a method's last argument, separate from the API parameters. `query` sets query parameters, `body` sets the body, and `headers` adds headers. Below, `id` holds the batch ID, while `baz` and `X-My-Header` are placeholders.

```typescript
await client.messages.batches.retrieve(id, {}, { query: { baz: "value" } });

await client.messages.create(
  {
    max_tokens: 1024,
    messages: [{ role: "user", content: "Hello, Claude" }],
    model: "claude-opus-5-6"
  },
  { headers: { "X-My-Header": "value" } }
);
```

Both `query` and `body` overwrite what the method would otherwise send, so existing values must be repeated.